**How context editing treats Claude Opus 5.5 and Claude Opus 5.6**

Context editing, a beta feature, is able to remove old tool results from a conversation. The two models experience that differently: a warning reaches Claude Opus 5.5 beforehand, while Claude Opus 5.6 receives none. After migrating, verify that your agent stores any results it will need later early enough that clearing doesn't take them away.